A platform engineer, Ingrid, told her team's agent to work in a folder she expected to be created on the fly. It was not, and sending further messages changed nothing. The agent runs as a Claude Managed Agents session on Amazon Bedrock (beta API). Listing events with `GET /anthropic/v1/sessions/{session_id}/events` reveals a `session.error` whose error type is `working_directory_error`.

Two conditions hold together here: the session's `working_directory` does not exist, and the user that the session's tools run as is not allowed to create it. The error's `path` field contains the `working_directory` value, or null if it could not be identified, so Ingrid can check it for a typo.

No retry will clear this error. She must either create a new session with another path or change the sandbox.